**`match.condition` and other response fields in a Claude Tag update**

`match.condition` holds an extra Common Expression Language (CEL) condition on a request, or `null` when there is none. It appears when the Claude Tag API (beta, Claude Enterprise organizations only) returns a Bundle's domain entry, but the API can't set it. An entry that was read and is being sent back as an update should therefore drop it. The update should contain only `match` and `action`, without response fields such as `id`, `bundle_id`, `read_only`, or `created_at`. The condition field is `Match.Condition` in C# and Go, and `request_match.condition` in Rust.